**Q: Am I right that Zoom's two classic survey scopes give the same set of APIs?**

Yes, as listed in the Zoom plugin's `classic-scopes.md` reference in Anthropic's knowledge-work-plugins repository. The Survey Management category of Zoom's classic OAuth scopes holds `survey:master` and `survey:read:admin`. Both carry the description "View survey information", and both are associated with the same four APIs:

- Get surveys
- Get survey info
- Get survey instances
- Get survey answers

All four are "Get" operations, and the category lists no other scopes.